An agency runs chatbots for several retail brands from one server process. Each brand has its own workspace, and the developer's workaround is to overwrite environment variables before creating each client.

The SDK client for Claude Models on Google Cloud (Anthropic managed), currently in beta, accepts the project and workspace directly. A value passed when the client is created wins over the environment variable. In Python:

```python
from anthropic import AnthropicGoogleCloud

client = AnthropicGoogleCloud(
    project="my-project-id",
    workspace_id="wrkspc_01AbCdEf23GhIj",
)
```

The names vary by language:

| Language | Project | Workspace |
| --- | --- | --- |
| TypeScript, PHP | `project` | `workspaceId` |
| Go | `Project` | `WorkspaceID` |
| Java | `.project()` | `.workspaceId()` |
| C# | `GoogleCloudClientOptions.Project` | `GoogleCloudClientOptions.WorkspaceId` |
| Rust | `.project()` | `.workspace_id()` |

The agency can create one client per brand with that brand's workspace ID and leave the environment untouched.